**Fixing damaged files in the Claude Desktop offline package on Linux**

When Claude Desktop on third-party (3P) reports missing or damaged files on a Linux device with the offline package, the fix is a reinstall followed by an app restart. The command depends on how the device receives the package. Devices served by your own apt repository use this:

```bash
sudo apt-get install --reinstall claude-desktop
```

Other devices need the `.deb` that matches the installed version:

```bash
sudo apt install --reinstall ./claude-desktop-offline.deb
```

To see which files are damaged before you reinstall, run `dpkg --verify claude-desktop`.